A freelance web developer in Lisbon had been building with Claude and wondered whether Anthropic had ever held a gathering on her side of the Atlantic where she could hear from the people making it.

Anthropic had. With Code w/ Claude London 2026, it brought its Code w/ Claude event to Europe. The London event ran for two days and brought together builders, developers and founders. Its program had three formats: keynotes, breakout sessions, and workshops, held with the teams building Claude. Anthropic's recap of the event, titled "Code w/ Claude London 2026: Rethinking how we build," was dated May 26, 2026, and described the event as having taken place that week. The recap covered two products, Claude Code and the Claude Platform.